# Three agents built on Claude, compared

Anthropic has published accounts of agents built by its own sales team, by Curative and by Cresta. Each agent does a different job.

| Organization | Agent | Built with | What it does |
|---|---|---|---|
| Anthropic's sales team | A Claude-powered buying agent | Claude Managed Agents | Answers most inbound customers, according to Carl Johnson |
| Curative | A deal-making agent | Agents on Claude | Negotiates 2,000+ provider contracts a week |
| Cresta | Conductor | Claude Agent SDK | Builds other agents |

Two of the three agents deal with parties outside the company that runs them. Anthropic's sales team rebuilt its inbound process with Claude Managed Agents, and Carl Johnson, a sales development leader at Anthropic, says the buying agent now answers most customers who come in. He also describes how that changed the way the sales team works. Curative's agent negotiates with providers as part of the company's effort to build a national provider network, at a rate of more than 2,000 contracts each week.

Conductor produces something else. Cresta turned its CX expertise into an agent builder, so Conductor's output is further agents. The Cresta team evaluates Conductor with every new Claude model.

The accounts also report different things. Curative's gives a weekly count, Johnson's gives a share ("most" inbound customers), and Cresta's describes a practice of repeated evaluation.